Yusuf builds a dashboard and brings two neighboring folders into his session: a design system and an API client. Claude knows the design system's conventions but not the API client's, although both folders have instruction files.

The folders use different file names, and Claude Code treats them differently here. For directories added with `--add-dir` while the environment variable `CLAUDE_CODE_ADDITIONAL_DIRECTORIES_CLAUDE_MD` is set, their `CLAUDE.md` loads and their `AGENTS.md` doesn't. The design system has a `CLAUDE.md`, and the API client has only an `AGENTS.md`.

This is one place where an `AGENTS.md` read through the **Project instructions** setting (the choice of which instruction files load, available from v2.1.277) behaves unlike a `CLAUDE.md`. For the API client's conventions to load with the added directory, Yusuf needs them in a `CLAUDE.md` in that directory.